**Reading further into a long web page in an Agent SDK session**

Some web pages are long enough that an agent needs to keep reading through them after a first fetch. The Claude Agent SDK for TypeScript addressed this in release 0.3.290, which extended the input of the WebFetch tool with a new field for continuing through such pages. That field is named `offset`, and it is not required on a call.